**Q: Batch status is ENDED. Which Java call gets me Claude's outputs?**

Use `client.messages().batches().resultsStreaming(batch.id())`. In the Anthropic Java SDK, it returns the Message Batches API results as a `StreamResponse<MessageBatchIndividualResponse>`. Open it in a try-with-resources block so that it gets closed, then iterate over `results.stream()`:

```java
import com.anthropic.core.http.StreamResponse;
import com.anthropic.models.messages.batches.MessageBatchIndividualResponse;

try (StreamResponse<MessageBatchIndividualResponse> results =
        client.messages().batches().resultsStreaming(batch.id())) {
    results.stream().forEach(response -> {
        String id = response.customId();
        System.out.println(id);
    });
}
```

Note the two packages: `StreamResponse` is in `com.anthropic.core.http`, separate from the batch classes. Each `MessageBatchIndividualResponse` is the result for one request, and `response.customId()` returns the ID that you assigned to it. Results come in any order, so rely on that ID.